**Comparison: account-level and product-level profit and loss in the Helium 10 plugin for Claude**

The Helium 10 plugin in the Claude marketplace lists seven profit-and-loss tools. Their names divide them by level, with four for the account and three for products. The names also distinguish a "summary" from a "breakdown", and some add the suffix `_series`.

| Form | Account level | Product level |
|---|---|---|
| Breakdown | `get_account_profit_and_loss_breakdown` | `get_product_profit_and_loss_breakdown` |
| Breakdown series | `get_account_profit_and_loss_breakdown_series` | `get_product_profit_and_loss_breakdown_series` |
| Summary | `get_account_profit_and_loss_summary` | `get_product_profit_and_loss_summary` |
| Summary series | `get_account_profit_and_loss_summary_series` | none listed |

Three of the four forms appear at both levels. The breakdown, the breakdown series and the summary each have an account version and a product version, and the paired names differ only in the word `account` or `product`. The summary series is listed at the account level alone.

According to its marketplace listing, the plugin is "Built for active brands with real account data across Research, Ads, and Commerce." The listing also says that the plugin makes Helium 10 a native part of Claude workflows, so that a user neither switches between dashboards nor exports a file to work with the data.

Access depends on the Helium 10 subscription. The plugin needs a Diamond plan that is active, and it does not support lower-tier accounts. A brand on a lower tier therefore falls outside the plugin's supported accounts at both the account level and the product level.